**Our auth provider had an outage yesterday and every user of our MCP server got bounced to the login screen. We return 401 whenever introspection fails. Is that wrong?**

Yes, and it explains the login screens. A `401` from a Model Context Protocol (MCP) server makes the client sign the user in again. If the token introspection endpoint can't be reached or returns an error, your server should answer the client with a `5xx` status instead.

The same rule covers a `401` that comes from the introspection endpoint itself. That response means the authorization server rejected your MCP server's own credentials, the ones it uses to call the endpoint. Don't forward that `401` to the client. Answer with a `5xx` in that case too.